A small product studio has two people with design needs. The marketer must turn out event graphics and export them, while the front-end developer must build screens that follow the designer's mockups.

The Claude Marketplace lists a plugin, a connection between an app and Claude, for each of them. The Canva plugin searches, creates, autofills and exports Canva designs, which fits the marketer's graphics work. The Figma plugin generates diagrams and, in the listing's words, "better code from Figma context," which fits the developer who is working from mockups in Figma. Both Canva and Figma are on the marketplace's "Most popular" list, and each person can add the one they need from claude.com/marketplace.